**House style: wording approvals for Claude Fable 5.2 agents**

These rules apply to everyone who replies to our Claude Fable 5.2 agents or edits their system prompts.

**Rule 1: Name the action in your reply.** When you want the model to keep going, state exactly what it should do. A bare "continue", a "go" or a thumbs-up is replaced by a full instruction.

| Avoid | Write |
|---|---|
| go | Yes, run the migration on the staging database |
| continue | Yes, open the pull request against the release branch |

**Rule 2: List specific actions in approval rules.** An approval rule is a system prompt line naming steps that wait for a person. Broad wording can hold up routine work. Anthropic ran simulated tasks with nobody present to approve, and a rule that put "sending messages to people outside this conversation" among the gated steps led Claude Fable 5.2 to hold back about half of its routine requests to colleagues and other teams. Write down the particular actions you want double-checked.

**Rule 3: Keep the application's own confirmation step.** Our prompts include Anthropic's persistence text, headed "# Finishing work", which contains lines such as this one:

```text
If you notice yourself inviting the user to redirect you or offering to wait, instead proceed on the next part of the task.
```

With this text Claude Fable 5.2 asks less often, so risky or irreversible actions still pass through a confirmation step that we maintain ourselves.

**Rule 4: Adapt the persistence text.** It is a starting point, and each agent's owner adjusts it to that agent's use case.